**I appended `data_dir` and `disable_telemetry` to the end of config.toml for the Claude Science desktop app. No effect, no error. Why?**

They probably sit below a line in square brackets, such as `[update]`, where Claude Science silently ignores them. Both belong above the first bracketed line:

```toml
disable_telemetry = true
data_dir = "<path>"

[update]
auto_update = false
```

Be careful when you fix `data_dir`. Moving that line up doesn't relocate work already on the computer, so members can stop seeing that work in Claude Science. This concerns the standalone desktop app, which has closed: access ended on December 16, 2026 (January 8, 2027 for Enterprise), and Claude Science is now in Claude.